Someone looking at a Timebase Atlas domain or library may want to know how its types are arranged in a hierarchy, what each one carries, how they are related and which libraries lie underneath. A plain-language account of these points, produced by reading the domain or library, comes from explain-model, a component of the Timebase Atlas plugin on the Claude marketplace.